**Q: Quality on our Claude app's eval is fine. The bill and the response times aren't. Is `/claude-api hillclimb` the tool for that too?**

The claude-api skill has a separate workflow for each of those goals:

- `/claude-api cost-optimize` is for cutting spend while quality holds.
- `/claude-api latency-optimize` is for cutting response time while quality holds.

`/claude-api hillclimb` is where you go when the goal is to hill-climb on the eval itself. Since your quality is already acceptable, pick `cost-optimize` for the bill and `latency-optimize` for the slow responses. The eval and baseline score that you built with `/claude-api build-eval` give you a way to measure whether quality held after a change.